Anthropic's guide on scaling agentic coding across an organization names two foundations for its advice. One is insight from Anthropic's Applied AI team, and the other is the set of lessons learned from Anthropic's customers. From these, the guide assembles its best practices for rolling out agentic coding tools, such as Claude Code, across an organization.